**Launch checklist: a webhook-driven backend for Claude Managed Agents async tools**

Use this list before a backend that wakes on webhooks begins creating new Claude Managed Agents sessions with `async_tools={"type": "enabled"}`. Under that setting the agent keeps working while calls are open. Leave it off on Amazon Bedrock, on a self-hosted Claude Managed Agents server and on models that don't support it.

**Finding calls**

- [ ] The backend has a second way to see calls. A call can wait on the client without a `session.status_idled` webhook ever being sent, so the backend either maintains an open stream or lists events for its `running` sessions as well.

**Starting calls**

- [ ] An `agent.custom_tool_use` event whose `evaluated_permission` is `allow` starts the custom tool (the tool your code executes) on arrival.
- [ ] A call marked `deny` is never executed.

**Running each call once**

- [ ] The event ID is written down before the tool starts, because repeated idle events can name one call, even a call that is already underway.
- [ ] The result is written down before it is sent.
- [ ] Both records live in storage that outlasts the backend process.

The Python sketch below shows that order. `store` and `run_custom_tool` are your own code, and error handling is omitted.

```python
def handle(call):
    if call.evaluated_permission != "allow" or store.started(call.id):
        return  # "ask" calls take a separate approval path
    store.mark_started(call.id)
    text = run_custom_tool(call) or "(no output)"
    store.save_result(call.id, text)
    client.beta.sessions.events.send(session.id, events=[{
        "type": "user.custom_tool_result",
        "custom_tool_use_id": call.id,
        "content": [{"type": "text", "text": text}],
        "is_error": False,
    }])
```